**Q: I assumed the OpenSTAAD MCP Server was self-contained, so I can add it to Claude and skip installing STAAD.Pro. True?**

No, that won't work. The OpenSTAAD MCP Server, the Bentley Systems Inc. plugin that connects Claude to STAAD.Pro through the OpenSTAAD API, has two conditions: STAAD.Pro must be installed locally, and it must be running. Having the program installed but closed doesn't meet the requirement. If you don't have STAAD.Pro yet, you can download it from Bentley at www.bentley.com/software/staad, then start it before asking Claude to work with your models.